Three weeks into an AI trial, Anselm sees that half of his claims-processing team has drifted back to the old routine, and one clerk has asked whether her job is safe. Anthropic's Enterprise AI Transformation Guide calls this user resistance and adoption gaps, and says that they emerge when team members feel threatened by AI or find new workflows disruptive.

The guide recommends several responses. People should be involved early in pilot design. Training should be hands-on and build confidence rather than just explaining features. Early adopters, who become internal advocates, should be celebrated. Finally, when a team member discovers a better way to use the technology, that insight should be amplified across the organization. For Anselm, this could mean replacing a feature walkthrough with a practice session, and sharing widely a shortcut that one of his clerks worked out.